**Q: I skipped the "Set up Cowork" banner when I first signed in. I assume setup is a one-time offer and I've missed it?**

You haven't missed it. The **Set up Cowork** banner that new users see is one way into the guided setup for Claude Cowork, and the `/setup-claude` skill starts the very same flow. That skill works anytime, so you can type `/setup-claude` in a new conversation and press enter whenever you want to go through setup or revisit it later. Either route takes you through picking your role, installing a plugin matched to that role, and connecting the tools the plugin uses.